**Five setups that let an edited history through**

Pointing at the wrong model id, using a platform that lacks the controls, omitting the header, misspelling the field, or passing through a proxy or gateway that strips `anthropic-beta` or `block_binding`: each can stop the Claude API's preserved-thinking check from running. In that state a replayed `thinking` block survives even though an earlier message was rewritten. The Python command `drop_block_probe.py --self-test` detects the missing drop on its edited replay, and reports it by exiting with code 1 and printing `NOT WIRED`.